Each quarter, operations lead Farid gathers his notes and asks Claude to help draft the company update. He repeats the same steps: open the desktop app, begin a working session, attach the documents folder, attach the notes file, and type the request. His team's planning tool allows custom link buttons, and he wants one for this.

The Claude Desktop deep link `claude://cowork/new` opens a new Claude Cowork session and is intended for "Open in Claude Cowork" buttons in your own tools. The optional `q` parameter prefills the composer, the box where the request goes, while `folder` and `file` take absolute paths to attach:

```
claude://cowork/new?q=Draft%20the%20Q2%20update&folder=%2FUsers%2Fme%2Fdocs&file=%2FUsers%2Fme%2Fdocs%2Fnotes.md
```

All the values are URL-encoded. After Farid clicks the button, Claude Desktop shows a confirmation dialog for the folder, because any folder supplied by a link counts as untrusted.